**T8 to T11: threats marked "(new)"**

The refined THREAT_MODEL.md in the Claude Cookbook recipe "The vulnerability detection agent" (April 22, 2026; Python Claude Agent SDK; claude-opus-4-7) contains four threats marked "(new)". The initial draft for the `canary` demo CLI stopped at T7 and lacked them:

- T8: social-engineering delivery
- T9: file-association or handler registration
- T10: post-exploitation blast radius
- T11: corpus/fuzzing exposure